**Listing a skill's versions with AWS credentials**

An AWS region, an access key ID, a secret access key, a session token and a workspace ID are the values that the following command combines with a skill ID to fetch that skill's versions:

```bash
curl https://aws-external-anthropic.$AWS_REGION.api.aws/v1/skills/$SKILL_ID/versions \
    -H 'anthropic-version: 2026-10-21' \
    --aws-sigv4 "aws:amz:$AWS_REGION:aws-external-anthropic" \
    --user "$AWS_ACCESS_KEY_ID:$AWS_SECRET_ACCESS_KEY" \
    -H "x-amz-security-token: $AWS_SESSION_TOKEN" \
    -H "anthropic-workspace-id: $ANTHROPIC_AWS_WORKSPACE_ID"
```

Authentication here is SigV4 request signing, and the workspace is named in a header. This is the form that the beta List Skill Versions endpoint takes on Claude Platform on AWS.